# Lecture notes: replacing a stored Claude API secret with proof of identity

A workspace API key *is* a credential. It is a static secret that has to be created, stored wherever the code runs, and rotated. Workload Identity Federation (WIF) offers another way to authenticate to the Claude API, intended for organizations that already run an identity provider (IdP): AWS IAM, Google Cloud, or any standards-compliant OpenID Connect (OIDC) issuer. The workload authenticates with a short-lived OIDC token from that provider, so no static secret exists to mint, store in CI, rotate, or leak.

**The actor.** Federation separates identity from credential. The identity is a service account (`svac_...`), a named, non-human principal in the Anthropic organization. It has no email, no password and no Console login. A service account *has* credentials: a service account key or a federated token acts as it. Since each workload authenticates under a name, it becomes easier to audit which workloads acted as which service account.

**The trust statement.** Three resources must be configured in the Claude Console before any workload can federate:

1. A federation issuer (`fdis_...`) registers the provider whose signature is trusted.
2. A federation rule (`fdrl_...`) states what the token's claims must look like.
3. A service account (`svac_...`) is what the matched workload may act as.

**The result.** The workload presents a signed JWT from its IdP. Anthropic validates the JWT against those trust rules and answers with an Anthropic access token. That token has three properties worth memorizing: it is short-lived, it is bound to one service account in the organization, and it is scoped to exactly one workspace.

**A limit.** Short lifetimes reduce the harm from a leak, but federated authentication is only as strong as the IdP that signs the JWT.